**Share**, in claude.ai and the Claude desktop app on Team and Enterprise plans, gives other members access only to a plugin that you created or uploaded yourself. It doesn't work that way for a plugin you added from a marketplace or one that your organization provides. **Share** can still appear on those plugins, but there it does no more than copy a link to the plugin's page or show who has access.